If you would rather the text you highlight in VS Code not go to Claude automatically, you can change that default behavior of the Claude Code extension. You need Claude Code v2.1.300 or later to do so. In VS Code's settings, turn off Attach Selection, whose identifier is `claudeCode.attachSelection`.